A software engineer at a logistics firm moved some of his video app's work off to a separate worker so the main part would stay free. Calls that used to succeed now come back with error code 2.

The Zoom plugin's troubleshooting guide for the Zoom Video SDK on Linux states the rule he broke: all Zoom Video SDK API calls must be made from the GLib main thread, the thread that runs the app's GLib main loop. Calling an SDK method from a `std::thread`, or from any other background thread, returns `ZoomVideoSDKErrors_Internal_Error`, which is error code 2. The guide's error table describes code 2, Internal_Error, as an SDK method called from the wrong thread.

His worker can keep doing its own processing, but the SDK calls have to go back to the main thread. The guide schedules them there with `g_idle_add()`.